**Comparing the evidence behind the four Anthropic Education Reports**

Claude Academy's "Collaborating with AI" collection contains four Anthropic Education Reports. They differ in whom they study and in what evidence they use, so a reader should know which report rests on which data.

| Report | Evidence | Subject |
|---|---|---|
| "The AI Fluency Index" | Thousands of Claude.ai conversations | How people develop AI collaboration skills |
| "How people check Claude's work" | 129 Claude Academy participants | What discernment looks like in work with Claude |
| "How university students use Claude" | Real conversations rather than surveys | How students bring Claude into academic work |
| "How educators use Claude" | 74,000 educator conversations | How faculty use Claude |

Three of the four reports study conversations. Anthropic's AI Fluency Index measures 11 observable behaviors across thousands of them on Claude.ai. The student report draws on real conversations instead of surveys to describe the place of Claude in university students' academic work. The educator report examines 74,000 conversations and shows faculty using Claude for three purposes: teaching, research, and building learning tools.

"How people check Claude's work" takes a different route. Anthropic asked people directly, putting the question of what discernment looks like to 129 participants in Claude Academy. Discernment is one of the four Ds of the AI Fluency framework.

The units differ accordingly. The figure 129 counts people, 74,000 counts conversations, and 11 counts behaviors.